Every time Omar wants help summarizing his renovation firm's projects, he copies chunks of email and chat into Claude.ai. The pasted text covers only what he remembered to grab, and he repeats the copying whenever a subcontractor sends something new.

Connectors and integrations replace that routine. Enabling them gives Claude direct access to a person's tools as live data sources rather than just pasted snippets. Claude can then search the tools itself for status updates.

Omar connects the tools his projects run on, which for a status report can be Google Drive, Gmail, Google Calendar and Slack. After connecting them, he makes sure each one is toggled on in the chat bar settings. From there he tells Claude where to look, for example a search term in Gmail or a named Drive folder, and asks for a consolidated tracker.